Amara administers developer tooling at a logistics company. An engineer asks her to approve a Claude Code mod that summarizes text with a model, and she needs to know who pays for those requests and whether the mod needs a key of its own.

In the Claude Code mods API, both model calls, `$.model.complete` (which sends the mod's prompt alone) and `$.model.fork` (which sends the conversation plus the mod's prompt), use the credentials of the session that the mod runs in. The cost therefore goes to the user's plan, API key, or cloud provider, whichever the session uses.

For Amara, this means that each engineer who runs the mod pays for its model calls through the same account as the rest of that Claude Code session. Mod authors should keep in mind that the people who run their mod carry the cost of every call.